Industry reports, conference attendee lists, trade publications and competitor landscapes are the places Claude is directed to look when it researches potential private equity targets. Web search is the tool for finding the companies that fit what the user asked for. This guidance is written into the Discover Companies step of deal-sourcing, a skill in Anthropic's GitHub repository anthropics/financial-services.